The value `"user_deleted"` is the deleted object type for Users in Anthropic's organization Users API. It appears in a `type` field, where it is both the default and the only value used for Users. Next to it is a `user_id` string that carries the ID of the User. Both fields belong to the object named `UserRemoveResponse`.